Credentials for a remote Model Context Protocol (MCP) server travel by two routes in Claude's beta MCP connector. A Managed Agents session supplies them by pointing to a vault, which leaves the agent definition free of secrets. A Messages API integration has more to do for OAuth servers: acquiring the access token and refreshing it are tasks for the developer's code. The current token is then sent inside that server's `mcp_servers` entry, in a line like this one:

```json
"authorization_token": "YOUR_TOKEN"
```